**Troubleshooting: a one-turn reminder stops working after the first tool call**

**Symptom.** An agent on Claude Opus 5.6, using the Claude Messages API, receives a system message with `clear_at: "next_user_message"` (a turn-scoped message, in beta under the `mid-conversation-system-clear-at-2026-08-21` header). The model follows the reminder on its first reply. After the application returns tool results, the reminder has no effect, even though the person has typed nothing new.

**Cause.** A turn-scoped message delivers its text only while no `role: "user"` message follows it in `messages`. Tool results go back in a `user` message, and that message counts even when it holds nothing but `tool_result` blocks. The first round of results therefore cleared the reminder.

**Fix.** Append a fresh copy after the tool-result message whenever the model should see the reminder. This per-turn reminder in a tool loop is the main purpose of the feature.

```json
[
  {
    "role": "user",
    "content": [{ "type": "tool_result", "tool_use_id": "toolu_02", "content": "..." }]
  },
  {
    "role": "system",
    "clear_at": "next_user_message",
    "content": "Request independent reads in one turn."
  },
  {
    "role": "system",
    "clear_at": "next_user_message",
    "content": "The shell exited with status 137."
  }
]
```

This excerpt shows the tail of `messages`. Two turn-scoped messages follow the last user message, a standing reminder and a one-off notice. Both render, in the order given.

**What not to change.** Do not delete the older copies to avoid duplicates, and do not move one copy forward each round. Leave them where they are. Only copies located after the most recent user message reach the model, so repetition in the array never becomes repetition in what the model reads.